Mei-Ling, a mobile developer on a Mac, has several Claude Code sessions running through the `claude agents` command. She stops the command, and its background service stops with it. She needs to know whether those sessions will carry on while she is at lunch.

They won't for long. Claude Code 2.1.295 (October 8, 2026) changed what happens when `claude agents` is stopped with its background service: running sessions stop in about a minute unless the command is run again, and a notice says so. The change applies on macOS, and on Linux without the service installed.

To keep her sessions alive, Mei-Ling runs the command again within that minute:

```bash
claude agents
```

If she wants the sessions to end, she does nothing and they stop in about a minute.